An app that streams Claude's Messages API responses on Microsoft Foundry, Amazon Bedrock, Amazon Bedrock (bedrock-runtime), or Claude Models on Google Cloud (either Anthropic managed or Google managed) needs to handle a response that a safety classifier stops. This streaming refusal is available there for all models and shows up as `stop_reason` `"refusal"`. The Managed Agents form, a refused turn that leaves the session idle, isn't listed for those platforms; it appears as a beta for Claude Platform on AWS and the Claude API only.